Claude Code sometimes rewrites the conversation on its own, either through compaction or by clearing old tool results out of context. If a request right after that re-processes previously cached content, the event is not added to the miss count. The `Prompt cache (main)` line in `/usage`, present in v2.1.251 or later, counts it as an expected rebuild. Until the first one occurs, the line leaves that part out entirely.